Fine-grained Tool Streaming comes with a benefit and an obligation. The benefit is that a Claude API developer receives tool inputs as they are being written. The obligation is that the receiving code must cope with JSON that is invalid or only partial. The feature has its own availability terms, which a developer checks before relying on it.